**The Design systems list in Organization settings > Artifacts**

On Claude Team and Enterprise plans, the Design systems list sits in Organization settings > Artifacts. It shows each design system that has been shared with everyone in the organization, along with its owner and the time it was last updated. A design system captures colors, fonts, and components once so Claude applies them to new decks and designs. The systems on this list are the ones users see when they start a new artifact, and the organization default is already selected for them.